**When an artifact app needs to run programs or change files**

Running programs and reading, changing, or deleting files without a prompt each time is something an installed Claude artifact app (beta) can request only if its organization permits it. Neither Team nor Enterprise plans permit it by default. An admin enables it with the setting named Full access to the computer, which depends on Install as app being on. K-12 organizations are barred from enabling it, as are those with HIPAA-ready configurations or a hybrid deployment.